A podcast producer who writes her own tools wants one combined recording of everyone in a Zoom call, as raw sound, along with the spoken words as text. She needs to know which numbers describe that format.

The example media handshake in the RTMS lifecycle guide matches her goal. The guide belongs to the partner-built Zoom plugin in anthropics/knowledge-work-plugins, and RTMS streams meeting media to a server over WebSockets. Setting `media_type: 9` asks for audio (1) plus transcript (8). The audio part of `media_params` then fixes the format:

```javascript
audio: {
  content_type: 2,          // RAW_AUDIO
  sample_rate: 1,           // 16kHz
  channel: 1,               // Mono
  codec: 1,                 // L16 (PCM)
  data_opt: 1,              // Mixed stream
  send_rate: 20             // 20ms chunks
}
```

With these values she gets mono 16kHz L16 PCM audio as a single mixed stream, delivered in 20ms chunks. Most of the values are codes, so `sample_rate: 1` stands for 16kHz.